**Q: I'm new to Zoom's React Native video package and trying to get a mental picture before I write anything. How is it organized?**

The Zoom plugin's `zoom-video-sdk-react-native` skill, in the anthropics/knowledge-work-plugins repository, describes the Zoom Video SDK architecture as a "provider + helper model". That phrase is its label for the SDK Architecture Pattern page at `concepts/sdk-architecture-pattern.md`.

It also calls the React Native wrapper, the `@zoom/react-native-videosdk` package, helper-heavy. The helpers it names cover audio, video, chat, share, recording and transcription, and the list ends with "etc.", so those six are examples and not the complete set. The skill's references include a Module Map and a React Native Reference Index.